**Our cost spreadsheet uses 313 tokens as the tool overhead for every Claude model. Still accurate for 4.5 and 4.6?**

No. The 313 figure belongs to Claude Opus 4.1, Claude Opus 4 and Claude Sonnet 4. The tool use system prompt, added automatically by the Claude API when a request uses `tools`, varies by model and `tool_choice`:

| Models | `auto`/`none` | `any`/`tool` |
| --- | --- | --- |
| Claude Opus 4.6, Claude Sonnet 4.6 | 497 | 589 |
| Claude Opus 4.5, Claude Sonnet 4.5, Claude Haiku 4.5 | 496 | 588 |
| Claude Opus 4.1, Claude Opus 4, Claude Sonnet 4 | 313 | 315 |

Counts assume at least one tool. The three 313-token models and Claude Sonnet 4.5 are retired except on certain cloud platforms.